# Comparison: How Claude Code and Claude Cowork Are Used

Anthropic's article "How people are using Claude Cowork" set the usage of its two agentic products side by side. The Cowork percentages below are shares of sessions sampled from May 11–31, 2026.

| | Claude Code | Claude Cowork |
|---|---|---|
| Typical use, per Anthropic | The key parts of a software developer's role | Connective, communications-focused work that surrounds every role |
| Example tasks | Building, debugging and shipping code | Drafts, slide decks, posts and proposals |
| Developers writing code | Much more likely here | Less likely here |

**Coding's place in Cowork.** Software development made up 8.7% of sampled Cowork sessions, the third-largest category. Anthropic found this small share perhaps unsurprising, given that developers prefer Claude Code for writing code. Content creation and copywriting, the second-largest category, was well ahead at 16.4%, though still under half of the 33.4% held by business process and operations. Anthropic noted that this synthesis-intensive communications work crosses roles such as marketing, communications, business development and project management.

**The rest of the top eight.** After software development came DevOps and infrastructure (7%), research and intelligence (6.4%), data analysis and business intelligence (5.8%), document processing and extraction (4.1%), and sales and revenue operations (4%).

**Claude Code was never used only by developers.** At its 2025 release, Anthropic said, the number of non-technical people trying it came as a surprise. Some who had never opened a terminal built agents to write spreadsheet formulas, remove duplicate files and organize folders.